Understanding an existing Cypress test is a different job from writing one, and the Cypress plugin in Claude's marketplace assigns it to a separate skill. A user who asks how a given end-to-end (E2E) or component test works, or who has a question about how Cypress is used and how it behaves, is served by the skill named `cypress-explain`.